The streaming refusal, a Claude stream that ends because a safety classifier stopped the response, matters in four situations. The first is an app that shows text to users as it arrives. The second is an app that acts on partial output, such as a tool call, before the response ends. The third is a conversation that continues after a stream stopped early. The fourth is code that follows the events of a session in Managed Agents, which is in beta.